**Troubleshooting: new prompts and an empty @ list in Claude Desktop on 3P**

Several surprises in Claude Desktop on 3P (third-party deployments) trace back to managed-configuration keys for MCP tool approvals. Start by checking `mcpPersistentAlwaysAllowEnabled`. This boolean, present since 1.24012.9 and `true` by default, offers the persistent "Always allow" options, and disabling it leaves only per-call or session-scoped approvals.

**A live artifact asks at every call.** That is expected while `mcpPersistentAlwaysAllowEnabled` is off. The prompt goes away only when the organization provides the server and sets the tool to `allow`.

**The built-in browser opens an internal site and then asks.** With the same key off, Claude opens a saved private-network site unasked, and it asks for approval to read or act there.

**Typing @ shows no files although `mcpFileMentionsEnabled` is `true`.** That key lets members reference files by typing @ in a chat, but three conditions leave the list empty. Nothing appears while `mcpPersistentAlwaysAllowEnabled` is `false`, where the `toolPolicy` setting blocks the search tool or makes it ask, or in Admin Console organizations under HIPAA.

**Scheduled tasks ask again after a restart.** Look at where `mcpScheduledTaskApprovalLifetimeDays`, the number of days a scheduled task reuses a persistent approval, comes from. If a bootstrap server delivers it, tasks request approval after each app start, and this lasts until the app has fetched the configuration.